When a developer builds a product on the Claude API and outside people or companies use Claude through it, Anthropic receives all of that traffic under a single organization, the developer's. Separating one customer's requests from another's, and from the developer's own usage, is the job of a Claude Platform feature called user profiles. Each profile stands for one end customer, whether an individual or a business.